**Can a district admin pick the model that Claude defaults to for our teachers?**

Yes. Admins of a Claude for Teachers school or district organization can set a default model for the organization, and the control is in Organization settings. It is one of the standard Claude Enterprise admin controls that come with the free organization for US K-12 schools and districts. The default model is distinct from model access. To control which models a particular teacher can use, assign that teacher a role, also in Organization settings. Roles govern the features, models, and connectors available to each member, while the default model is set for the organization.